A person who wants Claude to locate, draft, publish or model content held in Agility CMS, or to build pages and connect a front end to that content, can add a marketplace plugin made for those jobs. Two things underpin it: the official Agility CMS MCP server, and the permissions attached to the user's own Agility account. In the Claude marketplace the plugin appears under the name Agility CMS.